**`CLAUDE_CODE_PROVIDER_MANAGED_BY_HOST` and `managedSettings`**

`CLAUDE_CODE_PROVIDER_MANAGED_BY_HOST`, when set by a host that uses the TypeScript Agent SDK, changes how three keys in the host's `managedSettings` option (its policy-tier settings payload) are handled. Claude Code reads them straight from the payload rather than applying the usual merge rules:

- the model configuration, on Claude Code v2.1.222 or later
- `modelPricing`, on v2.1.246 or later, when no managed source sets it
- the `ENABLE_TOOL_SEARCH` env entry, on v2.1.247 or later